**Q: I want to allow just our #data-ops Slack channel in Google Cloud. Where do I find that channel's Claude Tag subject?**

Copy it from the channel's **Advanced** tab in Claude's admin settings. The subject identifies the agent, Claude's identity in that Slack channel. If the tab doesn't show a subject, you can learn it from Cloud Audit Logs after a first token exchange at your workload identity pool.

Before you add the subject to an attribute condition, an IAM grant, or a VPC Service Controls rule, check that it starts with your **Subject prefix**:

```text
wimse://identity.anthropic.com/org/<your organization ID>/agent/
```

That prefix carries your organization ID and appears in **Cloud roles** when you click **Connect a Google Cloud identity**.